**Can an agent on self-hosted Claude Managed Agents split a huge job across lots of other agents, or do I have to build that fan-out myself?**

The agent can do it through dynamic workflows, a beta feature. Faced with a large task, the agent writes a script that starts many agents and then combines what they produce. For a review of hundreds of documents, the script might start one agent per document. Your self-hosted server executes that script in the background, and each execution is called a workflow run.

You need access to self-hosted Claude Managed Agents first, which you request from your Anthropic account team. If your Claude Console organization already has access, sign in and switch to that organization.